Revision triggers are the named prompts for revisiting a personal AI use policy in Claude Academy's AI Fluency for Creative Work course. The course warns that a policy without them goes stale silently. For that reason, the exercise "Your Personal AI Use Policy" asks learners to name the triggers that will make them return to the policy, alongside deciding AI's role and setting disclosure commitments.